# Where Cowork tasks run when chat and Cowork are combined

Cowork tasks started in a Claude conversation run in the cloud on every device, provided chat and Cowork are combined. The two are combined when the message box has no separate **Chat** and **Cowork** options. A conversation begins as a chat and moves to the cloud once the task needs to run code or work with files. Pro, Max, and Ultra plans have no setting that lets you choose where a task runs, so starting it from Claude Desktop doesn't keep it on your computer.